The AirOps AI Marketing Platform is a product from AirOps that appears in the Claude Marketplace. Its listing carries the label "AI Search Platform" and states that the product is "Powered by Claude." AirOps describes the platform as a way for marketing leaders to win AI search through strategy, content systems, and multichannel execution.